Up to 300 seconds is how long a poller can sit blocked when a work item is redelivered for a live session in the OpenShell policy reference for Claude Managed Agents; after that, the second delivery gives up. The wait comes from a per-session lock that is not released until the session's worker ends. In the claude-quickstarts `openshell-policy` directory, that lock is held by `on-work.sh`.